`calculateUsage()` is the method of the client-side JavaScript `UsageTracker` class, from the partner-built Zoom plugin's minutes-calculation guide, that totals Video SDK usage. It loops over the tracked participants and adds up `(endTime - participant.joinTime) / 1000 / 60` for each. A participant who hasn't left is measured up to the current time. The method returns `sessionDuration`, `totalParticipantMinutes` rounded to two decimals, and `participantCount`.

```javascript
this.participants.forEach(participant => {
  const endTime = participant.leaveTime || now;
  const duration = (endTime - participant.joinTime) / 1000 / 60;
  totalMinutes += duration;
});
```